**Inference hooks configuration activity types**

`inference_hooks_config_updated`, `inference_hooks_config_deleted` and `inference_hooks_signing_secret_generated` are Claude Compliance API activity types that track how an organization's Inference hooks (request inspection through the organization's endpoint) are set up. `inference_hooks_config_updated` covers both creating and updating the configuration. `inference_hooks_config_deleted` means it was removed. `inference_hooks_signing_secret_generated` means a request signing secret was generated for the configuration. All three are valid `activity_types[]` values on `GET /v1/compliance/activities`.